Lightbringer, the patent and invention management plugin for Claude, includes eight tools with "invention" in their names. They are `create_invention`, `get_invention`, `get_invention_feedback`, `get_invention_template`, `list_inventions`, `submit_invention`, `update_invention`, and `validate_invention`. Three of the eight begin with `get_`, and `list_inventions` is the only one that uses the plural form.